**Overgeneralizing as a cause of regressions**

Overgeneralizing is rebuilding an entire prompt around a pattern spotted in one failed case. In eval hill-climbing, where a Claude-powered app is edited and re-scored round after round against a fixed eval, it is the most common way to push the score down. The remedy is proportion: the extent of an edit follows the number of cases that show the behavior, not how vivid a particular failure looked.